An image-editor skill is the example that the skill-creator guide in Anthropic's plugin-dev plugin uses to illustrate Step 1, understanding a Claude skill through concrete examples. The sample questions ask what functionality the skill should support (editing, rotating, anything else) and request examples of how it would be used. Another offers imagined requests such as "Remove the red-eye from this image" or "Rotate this image" and asks the user for other uses. The last one is "What would a user say that should trigger this skill?"